A manufacturer is starting an internal assistant that helps its maintenance crews search equipment manuals. The IT group has created a fresh, empty Azure subscription, and a developer wants to register it with Anthropic first and set up the model afterward.

That order is backwards. To link an Azure subscription in Anthropic's Verification Portal, where cloud accounts are tied to an Anthropic organization, a Claude model has to be deployed in Microsoft Foundry in that subscription already. The condition applies to the very subscription being linked, so a deployment elsewhere in the company doesn't meet it.

The developer deploys a Claude model in Microsoft Foundry in the new subscription first. After that, she opens the portal, clicks Link account, selects Microsoft Azure, and enters the subscription ID together with the directory (tenant) ID.